Not every tool call in an MCP App shows the user an approval prompt. When Claude calls an app tool, meaning a tool registered in the app's rendered view, the user is asked first unless a saved choice already covers the call. When the view itself makes the call, and the target is a tool on the app's own server, no prompt appears. The MCP Apps SDK method for that second, unprompted direction is `app.callServerTool`.